Lucia is finishing the interface for a book club's browser meetings. She wants it to react to whoever is speaking, to shared screens, to incoming messages, to recording status and to captions, but she needs the exact event names.

The Zoom plugin in Anthropic's knowledge-work-plugins repository lists them in its singleton hierarchy guide for the Zoom Video SDK for Web. Each is subscribed with `client.on()` and a payload callback:

```javascript
client.on('active-speaker', (payload) => { ... });
client.on('chat-on-message', (payload) => { ... });
client.on('caption-message', (payload) => { ... });
```

The audio events are `current-audio-change`, `active-speaker` and `host-ask-unmute-audio`. The share events are `active-share-change`, `peer-share-state-change` and `passively-stop-share`. The remaining features have one event each: chat uses `chat-on-message`, recording uses `recording-change`, and transcription uses `caption-message`.